A variable that captures only stdout will not contain the error report from a failed `ant` CLI call. Whenever the Claude API answers with an error, `ant` writes the method, URL and status, for example `GET "https://api.anthropic.com/v1/agents/agent_011CZZVDfwpymJkThABEftc3": 404 Not Found`, and then the response body. Both parts go to stderr. A script that wants to react to the failure can test the command's exit status, which is code 1 for an API error.